**Spotting a model switch while streaming Claude Fable 5 in Python**

To notice the moment a streamed Claude Fable 5 reply passes to Claude Opus 4.8 after a classifier block, inspect the events. This Anthropic Python SDK code uses server-side fallback (beta, Claude API and Claude Platform on AWS):

```python
from anthropic import Anthropic

client = Anthropic()
with client.beta.messages.stream(
    model="claude-fable-5",
    max_tokens=1024,
    messages=[{"role": "user", "content": "Hello, world"}],
    betas=["server-side-fallback-2026-06-01"],
    fallbacks=[{"model": "claude-opus-4-8"}],
) as stream:
    for event in stream:
        if (
            getattr(event, "type", None) == "content_block_start"
            and getattr(event.content_block, "type", None) == "fallback"
        ):
            print("switch point")
```

Streams served directly by the fallback model produce no such signal. When a switch does occur in the stream, its marker is a `content_block_start` event carrying a `fallback` block.